A support technician at a training company reads a log from the firm's Windows meeting client. Next to the automatic subtitles for a Zoom class, the log shows a status of 10, then 1, and at the end 0. She wants to know what these numbers report.

They match the `SDKLiveTranscriptionStatus` enum of the Windows Zoom Meeting SDK, which the event listener receives in `onLiveTranscriptionStatus` when the live transcription status changes. The captions guide in the Zoom plugin (anthropics/knowledge-work-plugins) shows four values:

```cpp
enum SDKLiveTranscriptionStatus {
    SDK_LiveTranscription_Status_Stop = 0,    // Not running
    SDK_LiveTranscription_Status_Start = 1,   // Running
    SDK_LiveTranscription_Status_User_Sub = 2, // User subscribed
    SDK_LiveTranscription_Status_Connecting = 10  // Connecting
};
```

Read against this list, her log says transcription was connecting (10), then running (1), and finally not running (0). A value of 2 would have meant that the user subscribed.